Detecting hazards and blind spots around construction and mining equipment in real time is done, in one approach, by putting computer vision models on the heavy machinery itself. The company that took this approach, after six years of work on its own models and a proprietary data infrastructure, is Presien, an Asia Pacific startup that Anthropic's case study describes as a physical AI company.